Special-case upgrade work in self-hosted Claude Managed Agents covers the additional steps that certain Kubernetes, Docker Compose, database, sign-in and network setups need. Two default rules govern it. The work happens while the old release is still running, and any setting you change goes only into the files of the new release. An individual special case can override these defaults, and its own instructions then apply.